**Q: I'm new to MCP and about to write my first tools in TypeScript. My plan was one tool per API endpoint, named something like `greet`. Does that sound OK?**

Both parts need adjusting, going by the quality checklist in the mcp-builder skill's Node/TypeScript SDK v2 guide (anthropics/skills). Tools should enable complete workflows instead of just wrapping API endpoints. Names should be snake_case with a service prefix, so `example_greet` rather than `greet`. Every tool also needs a `title`, a `description` that says when to use it, and correct `annotations`. This is where those fields go:

```typescript
server.registerTool(
  "example_greet",
  {
    title: "Greet",
    description: "Greet someone by name",
    inputSchema: z.object({ name: z.string().describe("Who to greet") }),
    annotations: { readOnlyHint: true }
  },
  async ({ name }) => ({ content: [{ type: "text", text: `Hello, ${name}!` }] })
);
```